Aisha leads HR at a nonprofit with three regional People partners. She saved an onboarding routine in Claude that works well, and she has been emailing its wording to colleagues so they can paste it into their own chats.

Skill sharing removes the copying. A skill is a saved set of instructions for one task, such as her `/first-week-plan` skill for drafting a new hire's first week. On Claude Team and Enterprise plans, a user can share a skill with other people, including People partners on an HR team. The exception is an organization where skill sharing is turned off, and there the option does not apply.

Her nonprofit is on the Team plan with skill sharing on, so Aisha shares the skill with her three partners. Each of them turns it on before using it.